Query string or request body: an app that signs people in with Claude (beta) picks one of these for parameters such as `scope` and `nonce`. Putting them in the query string makes it a standard authorization request, which uses the authorization endpoint `https://auth.claude.com/oauth/authorize`. Sending them in a body to `https://auth.claude.com/v1/oauth/par` adds a step, because the `request_uri` in the response must then go into the authorization URL. That second route is called a pushed authorization request.